After the yearly Helm upgrade and restart, a developer at an architecture-software firm marks credential renewal as done. Days later the server still logs expiry warnings, and they come from the polling processes that the firm built and runs itself for drawing-conversion jobs.

The Helm charts of self-hosted Claude Managed Agents renew only their own environment key. The firm's workers use a key that the developer created by hand, and such a key is replaced with the admin CLI, `cma-server-admin`, found at the top of the release archive.

The replacement has three steps. Create a new key for the same environment with `mint-key`. Set it as `ANTHROPIC_ENVIRONMENT_KEY` for each process that polls, and restart that process. When no worker uses the old key anymore, revoke it with `revoke-key`, after finding its ID with `list-keys`. An environment key is valid for 365 days, so replace it before then.